An online brokerage runs a job that checks Anthropic's access records inside a throwaway container. Each run fetches the newest signed statement, confirms the signature and exits, keeping nothing. The job passes every time, yet it could never notice that last week's history had been rewritten.

Verifying the beta Access Transparency transparency log depends on memory. A checkpoint is a signed statement that commits to every log entry so far, and the verifier needs durable storage for the last one it verified. On the next run, a consistency proof from the Compliance API shows that the latest checkpoint only extends the saved one. The saved copy turns "the log is consistent today" into "the log has been consistent since you started watching."

The job should persist that checkpoint between runs and execute at least daily. An hourly schedule is reasonable.